**New to this and short on infrastructure. Are there any Claude API tools where I don't have to host or run anything?**

Yes, the server-executed tools. There are four: `web_search`, `web_fetch`, `code_execution` and `tool_search`. For these, Anthropic runs the code. Your part is to enable the tool in your request, and the server handles everything else.

This differs from client-executed tools, where your application performs the operation and reports the output in a `tool_result` block. You never construct a `tool_result` block for a server-executed tool. Keep in mind that an Anthropic-published schema doesn't make a tool server-executed: `bash` and `text_editor`, for instance, are client-executed, and your application has to run them.